The Python, TypeScript and Go SDK workers are the only ones that mount memory stores on Claude Managed Agents self-hosted environments. In those SDKs, `EnvironmentWorker` downloads a working copy of each store attached to the session and syncs it. The `ant` CLI worker does not mount stores, and neither do the C#, Java, PHP, Ruby or Rust SDKs. A per-session container for a session with stores therefore runs `handle_item()`, `handleItem()` or `HandleItem()` as its entrypoint instead of `ant beta:worker run`.